The Claude PHP SDK's type mapping converts native PHP 8 property types into JSON Schema for structured outputs, the feature that makes Claude's response follow a schema:

| PHP type | JSON Schema |
| --- | --- |
| `int` | `"integer"` |
| `float` | `"number"` |
| `string` | `"string"` |
| `bool` | `"boolean"` |
| `array` | `"array"` |

A property whose type is a class implementing the `StructuredOutputModel` interface is emitted as a nested object.